**Office agents via a gateway. Format for the collector URL and headers? Trailing slash matter? What if it's blank?**

In direct provider deployments of Office agents (Amazon Bedrock, Google Vertex AI, or a gateway), two keys describe the custom OpenTelemetry collector.

`otlp_endpoint` is the HTTPS base URL of your OTLP (OpenTelemetry protocol) collector. A trailing slash doesn't matter, because the add-in strips it and then appends `/v1/traces`. With `https://otel-collector.your-domain.com`, traces go to `https://otel-collector.your-domain.com/v1/traces`.

`otlp_headers` is optional and carries authentication headers in the same format as the `OTEL_EXPORTER_OTLP_HEADERS` environment variable:

```
key1=value1,key2=value2
```

If `otlp_endpoint` is unset or empty, no custom collector is configured and the add-in falls back to default behavior.